Passing `apiKey:` to the Anthropic PHP SDK's `Client` constructor sets the API key directly:

```php
use Anthropic\Client;

$client = new Client(apiKey: 'your-api-key');
```

Its intended use is narrow: only when a specific key must be injected. The string `'your-api-key'` is a placeholder, and real keys should not be hardcoded. For Claude Managed Agents work in local development, the plain `new Client()`, which resolves credentials from the environment, is preferred.